To support safety on the 510(k) pathway, a protocol draws on safety data from the predicate device and justifies why the investigational device has a similar profile. The expected risk category varies by class: exemption is usual for Class I unless the device is significant risk, either significant or non-significant risk is possible for Class II, and significant risk is usual for Class III, which requires a PMA (premarket approval). This is how Anthropic's clinical-trial-protocol skill describes devices in Section 10.6, Safety Oversight.